HTTP 403 is a response that a script may get from `claude.ai` when it requests the offline installer for Claude Desktop on third-party (3P). The fix is to change only the host in the download URL and keep the path. A script that fetches the Apple silicon macOS installer would request `https://api.anthropic.com/api/desktop/darwin/arm64/offline/latest/redirect`, with `claude.ai` swapped for `api.anthropic.com`.